Work on object records, as distinct from the objects themselves, is served by four tools whose names end in `_object_record`. Two are named for retrieval and two for adding or removing a record:

```
get_object_record
find_unique_object_record

create_object_record
delete_object_record
```

These record tools belong to the Unify plugin for Claude, a sales prospecting plugin that is listed at claude.com/marketplace/plugins/unify.